The HubSpot integration for Claude includes five tools for CRM (customer relationship management) records among those named on its Claude marketplace listing:

- `get_crm_objects`
- `manage_crm_objects`
- `search_crm_objects`
- `query_crm_data`
- `search_owners`

The listing describes the integration as able to search and update HubSpot contacts, companies, deals, tickets, campaigns and more without leaving Claude.